**Fitting the closing options to the redraft**

An unverified rule status and a missing policy owner each change the choices offered at the end of a Policy Redraft Memo. In the first case, the "get more info" choice, option 2, is moved higher in the list. In the second, the "escalate" choice, option 3, is made specific. These adjustments apply to the next-steps decision tree that Claude is instructed to tailor by the `/policy-redraft` skill, which belongs to the regulatory-legal plugin in Anthropic's claude-for-legal GitHub repository.